**Design note: staff access to transcripts and review files in an EFS bucket**

An Enterprise Frontier Safeguards (EFS) bucket on Claude Platform is an Amazon S3 bucket, encrypted by one KMS key, that holds retained data, transcripts and review files. Staff access belongs in the staff's own IAM policies. Nothing the Terraform setup created has to change for it, and the bucket configuration, bucket policy, key policy, roles and role policies should not be edited after the apply, other than by setting `review_expiry_days`. The same caution about the setup rules out applying it where an older file was applied, which could delete older roles like `anthropic-efs-ingest`.

| Need | Grants |
|---|---|
| Read current files | `s3:GetObject` under `transcripts/`, `review-cases/`, `review-responses/`, `review-summaries/` and `review-notices/`; `s3:ListBucket` limited to those folders by an `s3:prefix` condition; `kms:Decrypt` on the key |
| Read earlier versions | Also `s3:GetObjectVersion` and `s3:ListBucketVersions`, with the same limits |
| Write responses | Also `s3:PutObject` on `review-responses/*`, plus `kms:GenerateDataKey` and `kms:Decrypt` on the key |

Folder limits matter because the key that protects transcripts also encrypts retained data. Users should receive no S3 grant on any other folder.

Version access is useful because a review file that has expired, been replaced or been deleted lingers as a noncurrent version for `review_expiry_days` again, or at most 3 days for a summary. It disappears immediately only when all its versions are deleted.

Responses are written with the bucket's default encryption. A response encrypted under some other KMS key is unreadable to Anthropic.

Role naming needs care as well. The bucket policy turns away roles named with the `anthropic-efs-` prefix, except pathless roles in this account whose names continue with the setup's 20-character digest and a hyphen. A staff role should avoid that string in both its name and its path.